**When a Threads API analytics call comes back with nothing, I can't tell whether I lack permission or there's simply no data. Am I right that the Threads Insights plugin has a skill for sorting that out?**

You are. The Threads Insights - Automations.app plugin in the Claude marketplace includes `threads-api-readiness`, which separates permission issues from data that is empty or unavailable. That is the distinction you are trying to draw. The skill applies at two stages: preparing authorized Threads API analytics access, and troubleshooting that access when something goes wrong. In both cases its stated scope is authorized access to Threads analytics.